**Switched to streaming. Which event carries the caching numbers?**

*Before, I read them off the finished Claude API response. Now I get a sequence of events and don't know which one to inspect.*

Look at `message_start`. When you stream a Claude API response, that event delivers the prompt caching metrics. Without streaming, they sit within `usage` in the response. The fields are the same three in both cases:

* `cache_creation_input_tokens`: tokens written to the cache when a new entry is created
* `cache_read_input_tokens`: tokens retrieved from the cache for this request
* `input_tokens`: tokens after the last cache breakpoint, neither read from nor used to create a cache

Have your stream handler record them when `message_start` arrives.